Nothing the API returns decides what gets trusted when you verify Anthropic's beta Access Transparency transparency log with its official tool. Two anchors stay on your side: log signing keys compiled into the verifier release, and the expected origin string, computed from an organization UUID you took from the Claude Console. A mismatch in a checkpoint's origin line leads to rejection. Because keys live in the binary, a key rotation means upgrading on the switch date. The tool is `axt-verify`, an open-source single Go binary you run yourself, and the UUID goes in through `--org`.